A wedding DJ's playlist agent looks up songs and tempos through tools, and comments as it goes. On Claude Opus 5.6, a brief "Checking the tempo now." reaches the screen, yet longer commentary on how the set is shaping up never does. The developer suspects a bug in the front end.

The front end is showing what it receives. Claude Opus 5.6 treats text between tool calls differently by length. A sentence or two stays in `text` blocks. Anything longer counts as a progress update, and progress updates are hidden along with the model's reasoning because `thinking` blocks are empty by default.

Summaries of the hidden content are available through the `display` field of `thinking`. The value `"summarized"` returns summaries of progress updates and reasoning, mixed together. The beta value `"updates"` summarizes progress updates only and needs the `thinking-display-updates-2026-08-18` beta header.